**`system` and `developer` roles in OpenAI SDK calls to Claude**

Messages with the `system` or `developer` role do not keep their position when they pass through Claude's OpenAI SDK compatibility layer. The layer lifts all of them out of the conversation, joins them with a single newline (`\n`) between each, and supplies the result as Claude's top-level `system` field, ahead of every message. This is called hoisting. System instructions that need to enter partway through a conversation require mid-conversation system messages in the native Claude API.